Viktor's infrastructure team routes Claude Code traffic through the company's LLM gateway. Today he hands out gateway credentials one developer at a time and tracks them in a spreadsheet. He would rather people use the work accounts they already sign in with every morning.

The Claude Code setting for this is `inferenceIdpOidc`, one of the authentication and provider settings. It has developers sign in to the organization's LLM gateway with their company accounts.

Its scope is managed settings only, meaning the settings that an organization deploys. A developer cannot turn it on from the user file `~/.claude/settings.json`, and it is equally out of scope in a repository's `.claude/settings.json` or `.claude/settings.local.json`. Viktor therefore adds `inferenceIdpOidc` to the managed settings his team deploys, and developers then use their company accounts at the gateway.